**Q: We use our own encryption key with Claude, and I've been counting decrypt calls in CloudTrail as the number of times someone at Anthropic read our data. Is that valid?**

No, the count won't map to reads. For organizations with customer-managed encryption keys (CMEK), the cloud KMS audit log does record Anthropic's use of your key. That applies to CloudTrail, Cloud Audit Logs, and Azure Monitor. However, keys are cached for short periods during operation, so an individual human read does not necessarily produce its own KMS decryption entry.

The KMS log is therefore not a per-read record. If your organization also has Access Transparency enabled, human views of covered content by Anthropic personnel appear as `anthropic_access` events in the Compliance API Activity Feed, and that feed is where to count them.